**Testing a disabled telemetry destination**

An OpenTelemetry destination that is currently disabled can still be sent a test span through the Claude API. Running the test leaves the destination's `state` as it was, and its `delivery_health` and configuration stay the same too. The endpoint that behaves this way is Test a Telemetry Destination, reached with a `POST` to `/v1/organizations/telemetry_destinations/{destination_id}/test`.